A CTO is willing to let an AI teammate pick up small bugs from chat, provided it never guesses at requirements and never ships code unreviewed. She needs wording for those rules.

The Claude Tag guide for startups (November 13, 2026) offers a starter instruction for its "Thread to PR" use case, posted in a Slack channel where Claude has been added:

```
@Claude remember for this channel: when someone describes a bug or small feature, work on it in its own thread. Check for an existing ticket and read the related code first. If details are missing, ask for them or for a real example instead of guessing. If the change is small and contained, open a draft PR with a short summary of what changed and how you tested it. Never merge; a person reviews and approves. If it's too big or risky, say why and suggest a ticket.
```

A draft pull request (PR) is opened only for small, contained changes. Merging stays with a person, and larger or riskier work gets an explanation and a suggested ticket.